Turning on stricter linting in a concert-ticketing support bot flags dozens of `any` annotations around its Claude calls. The developer's first plan is to print a few requests and responses, then write interfaces that mirror what appears.

That work is already done in the Claude TypeScript SDK, `@anthropic-ai/sdk`, whose types are meant for all API data structures. Equivalent interfaces should not be redefined by hand. Types such as `Anthropic.MessageParam`, `Anthropic.Message` and `Anthropic.Tool` come with the default import, so replacing each `any` means picking the matching one:

```typescript
import Anthropic from "@anthropic-ai/sdk";

const messages: Anthropic.MessageParam[] = [
  { role: "user", content: "Can I move my seats to the balcony?" },
];

function logReply(reply: Anthropic.Message) { /* ... */ }
function registerTool(tool: Anthropic.Tool) { /* ... */ }
```

Those three are examples, and the same rule covers the bot's other Claude API structures: use the SDK's type where a home-made copy would otherwise go.